**New to Claude Code in VS Code. How do I get back to earlier conversations, and how do I file one of them into a group?**

From a conversation's editor tab, click the **Session history** button to open past conversations. That button is the route in the Claude Code VS Code extension whether the **New Look** setting (`claudeCode.newLook`, which changes the design of the chat panel and sessions list) is on or off. With New Look off, the button can be missing, and in that case you use the sessions list instead.

For grouping, right-click the session. The menu wording varies with the design. When New Look is on, choose **Move to Group...**. When it is off, choose **Add to group** or **New group from session**.